An infrastructure administrator hosts Claude Code sessions on her company's own machines. A setup script there fetches code from a repository stored in a folder on the same disk, and after an upgrade that fetch needed extra configuration.

Her script is a lifecycle hook on the self-hosted runner, and Claude Code 2.1.280 changed how git behaves inside such hooks in two ways. First, git in lifecycle hooks ignores hook folders and programs named in the runner's shared git files. Second, local-path remotes and `git://` remotes there need `GIT_ALLOW_PROTOCOL`. Her repository on disk is a local-path remote, so she has to supply `GIT_ALLOW_PROTOCOL` for the fetch. If her script had also relied on a git hook folder or program named in the runner's shared git files, git would ignore that as well.